If an owner has to check a new skill's output by hand on every run, automating the task has saved them nothing. An untested skill ends up in that position, being checked manually forever. To avoid this outcome, Claude is instructed not to skip the test run after writing a skill for the owner. The instruction is one of the "What not to do" rules in `build-agent`, the skill-building skill that Anthropic includes in its Small Business plugin.